A release engineer named Odette keeps a text file of boilerplate requests. Before every deployment she copies one into Claude Code and edits the date by hand. Her team runs an MCP server and could store that text there.

An MCP prompt fits: it is a saved message offered by an MCP server. A developer adds it by writing a function in the server's code that returns the message. In Claude Code, Odette then types `/` and picks the prompt from the list of commands, and Claude Code adds the saved message to the conversation.

The changing date is covered too, because an MCP prompt can have blanks for short values, such as a date. The prompt is only a message and changes nothing by itself; any action happens through MCP tools that Claude calls.